Before launch, the developer of a house-hunting assistant wants a short list of defenses against listings that hide instructions for the model. The assistant reads listing pages while a slow valuation runs through async tools on the Claude Messages API, which means a first `tool_result` with `status: "running"` and a late one with the figure.

Three practices apply:

- Treat all tool output as untrusted, and keep it inside `tool_result` blocks.
- Have the code state in the result where third-party text came from.
- Escape angle brackets in third-party text (`<` becomes `&lt;`, `>` becomes `&gt;`), except in text that Claude must see exactly.

These lower the prompt injection risk, and they don't remove it. If the assistant can pay a holding deposit, the application's own code still has to enforce the approval for that payment.